A `bash` call under the `always_ask` permission policy can be denied with no prompt at all in self-hosted Claude Managed Agents. The trigger is an invisible or control character in the command. Because some of these characters can hide text, your server rejects the call. Look first for Windows line endings and for non-breaking spaces that came in through a paste, which are the likely causes. The remedy is to have the agent write such characters as escape sequences.